**Username in claude.ai, password on the self-hosted Agent Proxy**

For a service that signs in with a username and password, Claude Code's self-hosted Agent Proxy splits the two parts when you use a secret reference, which is an id naming an entry in the proxy's secrets file. Only the password is the stored secret. You type the username as plain text in the form on claude.ai, where an empty name, a colon, or a control character isn't allowed. The proxy puts a colon between the two parts itself and sends the result as `Authorization: Basic`. This is how the Basic credential type works.